**Q: I'm new to monitoring Claude Code. Can I see when somebody on my team installs a plugin, and tell whether it came from Anthropic?**

Yes. With OpenTelemetry event export enabled, Claude Code logs `claude_code.plugin_installed` when a plugin installation finishes, for instance one started from the `/plugin` command. Two attributes answer your question. `marketplace.is_official` holds the string `"true"` when the plugin came from an official Anthropic marketplace and `"false"` for any other marketplace. `install.trigger` holds either `"cli"` or `"ui"`. To export events, enable telemetry and a logs exporter:

```bash
export CLAUDE_CODE_ENABLE_TELEMETRY=1
export OTEL_LOGS_EXPORTER=otlp
export OTEL_EXPORTER_OTLP_PROTOCOL=grpc
export OTEL_EXPORTER_OTLP_ENDPOINT=http://localhost:4317
```

Then filter for `marketplace.is_official` equal to `"false"` to list installs from non-official marketplaces.